**When a setting blocks Claude Code mods**

Your own settings can stop mods through `disableAllHooks`, and your organization's policy can stop them too. To detect this from the shell without starting a session, go to a directory that contains no mod and run:

```bash
claude plugin test
```

A block from either cause makes Claude Code print a message that includes `hooks modules are turned off here`. The same wording covers both, so check your settings as well as the organization's policy.